Piotr supports a team of contractors on Windows laptops that belong to a client. He needs to set Claude Code policy for them, but his attempts to write to the machine-wide part of the registry are refused.

Claude Code managed settings have a delivery mechanism for this case: a Windows `HKCU` registry value. It is the one to use when you can't write the machine-level `HKLM` key, which is where MDM or OS-level policy goes on Windows.

Claude Code reads the `HKCU` value at startup and checks it for changes every 30 minutes. It carries the same policy keys as a `settings.json` file, apart from a few tied to particular sources. Piotr should also find out whether another mechanism already delivers policy to those laptops, because Claude Code by default uses one mechanism and ignores the others.